**Just moved our stack to a second AWS region. Should I assume the Claude models we use on Amazon Bedrock are offered there too?**

Don't assume it. Anthropic model availability on Amazon Bedrock varies from one AWS region to the next, so a Claude model offered in your first region may be missing from the second. AWS's documentation on model availability by region carries the latest information, and it's the place to look before you deploy. Availability is separate from access: calling Claude on Bedrock also requires that you request access to Anthropic models, which you do in the AWS Console by opening Bedrock and then the Model Access page.